An IT administrator, Yusuf, gets a ticket: a developer's new sessions in the Claude Desktop Code tab never appear on her phone by themselves, although she chose to have them connect.

The feature involved is Remote Control, which makes local and SSH sessions visible on other devices. New sessions connect automatically according to the **Use Remote Control from your phone and other devices** dropdown, found in **Settings > Code** or **Settings > Claude Code**. One thing overrides it: when `remoteControlAtStartup` is `false` in managed settings, new sessions don't connect on start. Yusuf finds exactly that value in the managed settings he deployed.

The key also matters for people who have never saved a choice. Until they do, Desktop follows `remoteControlAtStartup` from their user or managed settings.